The Claude API's code execution tool needs no tool-handling loop in the developer's application. The API runs each command server-side and gives Claude the result within the same request. One exception involves client tools, whose results the application itself supplies in `tool_result` blocks. If Claude calls a client tool alongside code execution, the response contains the code execution call without its result. That result appears in a later response, once the `tool_result` blocks for the client tools have been sent back.